**Q: Some weeks nothing dramatic happens in my sectors. I take it the S&P Global funding-digest slide can then go out with no red or green flags at all?**

Yes. The funding-digest skill in the S&P Global plugin (anthropics/financial-services repository) says to use no color at all if no data point warrants an indicator, and it calls a fully monochrome slide "perfectly correct."

When something does warrant one, two semantic colors are available, to be used sparingly. Muted red `C0392B` marks down rounds or negative signals, and appears only as a small dot, tag or single-word highlight, never as a fill or background. Muted green `2E7D32` marks standout positive metrics, such as a new unicorn or an outsized round, with the same minimal usage: a dot, a small tag or a single highlighted number.